When something in a search campaign needs a human call, one Claude marketplace plugin flags it, by its listing's account. Two further tasks are named alongside that one: writing and refreshing the copy for responsive search ads, and auditing conversion tracking. The plugin, which works with Google Ads and Microsoft Advertising (Bing Ads), is Adspirer Search Ads.